**Do Benchling, BioRender, Owkin or Sage Bionetworks have servers in Anthropic's Bio-Research plugin?**

All four are among the MCP server providers in the Bio-Research plugin, each under its own category placeholder. Benchling is the lab data management platform and appears as `~~lab platform`. BioRender is for creating scientific illustrations, as `~~scientific illustration`. Owkin offers AI for biology, covering histopathology and drug discovery, as `~~AI research`. Sage Bionetworks provides collaborative research data management, as `~~data repository`. The plugin's CONNECTORS.md file is the place to look if a placeholder is unfamiliar or you need to check which tools are connected.